`tool_call` and `tool_result` are the roles for tool activity in an eval trace file (`traces/<id>_rep<k>.json`) from the `/claude-api build-eval` workflow for Claude apps. Each call is a separate entry with `name` and its pretty-printed arguments as `content`, and each result is an entry with `content`. The optional `thinking` field holds extended thinking and sits on the assistant or `tool_call` turn that the thinking preceded.

```json
[
  {"role": "tool_call", "name": "get_quote",
   "content": "{\n  \"symbol\": \"AAPL\"\n}",
   "thinking": "Need the current price."},
  {"role": "tool_result", "content": "{\"price\": 187.42}"}
]
```